Will adding a large dataset to a Skill crowd Claude's context window on tasks that never touch it? It will not, because files start consuming context only when they are accessed, and unused material brings no penalty. The same holds for comprehensive API documentation and extensive sets of examples. For this reason, Agent Skills on Claude Platform, which are directories of instructions and supporting files, are described as having no practical limit on bundled content.